**Q: A coworker swears Claude Sonnet 4.5 still works, but I can't use `claude-sonnet-4-5-20250929` on the Claude API. Who's right?**

Possibly both of you, depending on the platform. Claude Sonnet 4.5, full ID `claude-sonnet-4-5-20250929`, was retired on Nov 30, 2026. That date covers the Claude API, Claude Platform on AWS, Claude Models on Google Cloud (Anthropic managed) and Microsoft Foundry, and the model is no longer available there.

Amazon Bedrock sets its own schedule, and its `bedrock-runtime` still serves Claude Sonnet 4.5. A coworker calling through `bedrock-runtime` can therefore still reach it. For your Claude API code, you need a different model; the current Sonnet is Claude Sonnet 5.6, ID `claude-sonnet-5-6`.